**Q: After my app refreshes an MCP token, must I create a second credential in the vault, or can the stored one be changed? I'm using Go.**

The stored one can be rotated in place. In Claude Managed Agents, a vault holds MCP credentials, and `client.Beta.Vaults.Credentials.Update` changes an existing OAuth credential, for example after a token refresh:

```go
_, err = client.Beta.Vaults.Credentials.Update(ctx, credential.ID, anthropic.BetaVaultCredentialUpdateParams{
    VaultID: vault.ID,
    Auth: anthropic.BetaVaultCredentialUpdateParamsAuthUnion{
        OfMCPOAuth: &anthropic.BetaManagedAgentsMCPOAuthUpdateParams{
            AccessToken: anthropic.String("xoxp-new-..."),
            ExpiresAt:   anthropic.Time(time.Date(2026, time.May, 15, 0, 0, 0, 0, time.UTC)),
            Refresh: anthropic.BetaManagedAgentsMCPOAuthRefreshUpdateParams{
                RefreshToken: anthropic.String("xoxe-1-new-..."),
            },
        },
    },
})
```

Watch where the IDs go. `Credentials.New` takes the vault ID as its positional argument. `Credentials.Update` takes the credential ID there and expects the vault ID in the `VaultID` field, so keep both IDs available.